Snow reports reach a ski resort's planning tool at unpredictable times. Some mornings the report is uploaded before the Claude agent starts on the lift schedule, and other mornings it arrives while the agent is already running. The developer needs to cover both cases.

Claude Managed Agents, reached through `client.beta()` in the Anthropic Java SDK, offers one route for each moment. A session is a single run of an existing agent, and an uploaded file joins it as a resource. At creation time, use `.addResource(...)` on `SessionCreateParams.builder()`. Once the session is open, call `client.beta().sessions().resources().add(session.id(), ...)`. Both routes take a `BetaManagedAgentsFileResourceParams` built with `.fileId(file.id())`, where `file` is what the upload returned.

```java
var report = BetaManagedAgentsFileResourceParams.builder()
    .fileId(file.id())
    .build();

// Early report: .addResource(report) on SessionCreateParams.builder()

// Late report, session already open:
client.beta().sessions().resources().add(session.id(), ResourceAddParams.builder()
    .betaManagedAgentsFileResourceParams(report)
    .build());
```